**Worked example: a Python preflight check before launching with Linked billing**

Dana's team plans to use Linked billing, which charges Claude API requests to organizations that customers link to the app. She writes a small check for each planned request type: is the model supported, and which beta header value does it need?

```python
SUPPORTED = {
    "claude-haiku-4-5-20251001", "claude-haiku-5-5",
    "claude-sonnet-4-6", "claude-sonnet-5", "claude-sonnet-5-5", "claude-sonnet-5-6",
    "claude-opus-4-5-20251101", "claude-opus-4-6", "claude-opus-4-7", "claude-opus-4-8",
    "claude-opus-5", "claude-opus-5-5", "claude-opus-5-6",
    "claude-mythos-preview", "claude-mythos-5", "claude-mythos-5-1", "claude-mythos-5-2",
    "claude-fable-5", "claude-fable-5-1", "claude-fable-5-2",
}

def preflight(model: str, sends_billing_policy: bool):
    beta = "user-profiles-billing-2026-10-01" if sends_billing_policy else None
    return model in SUPPORTED, beta
```

The set holds all 20 supported models. For `claude-sonnet-5-6` with `billing_policy`, the function returns `True` and `user-profiles-billing-2026-10-01`. For a request without `billing_policy`, it returns `None` as the header value, since only requests that send `billing_policy` need this header. Dana notes that the check may need revisiting: Claude Platform OAuth is a prerelease Beta Service whose endpoints, parameters and behavior can change, and it might not be suitable for production use.

Passing the check doesn't open the app to customers. Dana still has to try it with named test users, prove her domain, publish, and wait for Anthropic's review. She follows progress on the Claude Console's OAuth apps page at https://platform.claude.com/customers/oauth-apps:

- **Testing** shows while the app is unpublished.
- **In review** shows while Anthropic reviews the app, or later a change to it.
- **Not approved** shows if Anthropic reviewed the app or change and declined it.
- **Active** shows once the app is live and any eligible customer can link.

She schedules the customer announcement for after the status reads **Active**.